An editor who prepares research notes for publication wants to know what written file to expect from the valuation stage, and how long each part will be.

Task 3 (Valuation Analysis) of the initiating-coverage skill, in Anthropic's anthropics/financial-services repository, produces a written document of 4-6 pages named on this pattern:

```
[Company]_Valuation_Analysis_[Date].md
```

It opens with an executive summary that includes the price target. The discounted cash flow (DCF) analysis takes 1 page with its sensitivity table, and the comparable companies analysis takes 1 page with its statistical summary. Precedent transactions, meaning past acquisitions, get 0.5 page if applicable. The valuation summary and football field, a chart of each method's low-to-high range, take another 0.5 page. The investment recommendation fills 1 page, and key catalysts and risks fill 1 page.